**I suspected we'd hit the client limit on our Claude Enterprise MCP tunnel, but I searched the recent logs with `--since` and found nothing about capacity. So it's something else?**

Your filter may have hidden the evidence. A tunnel client that is refused at the limit waits and repeats `relay authenticated`, while the line that confirms the cause, `relay reports this tunnel at capacity`, appears only in about the first minute of that wait. Read the tunnel client's log again without `--since` and search for that line.

One exception applies on Helm: if the line is an older one and comes from a pod that shows `2/2` under `READY`, it needs no action.